**Nudging a forgotten incident without closing it**

An open incident can go silent for longer than a team's policy window allows. Drawing attention to it takes three independent signs of abandonment before Claude may act, and the supporting evidence is posted alongside. The incident is not closed by this step; a single update from a human makes it active again. This mechanism is the stale flag in the incident state machine of Anthropic's On-Call Kit, the repository anthropics/oncall-kit, and it is the one state transition in that machine that Claude drives.